**What never belongs in an MCP log message**

Internal system details that could help an attacker, information that identifies a person, and secrets or credentials are all banned from the log messages of a Model Context Protocol (MCP) server, at MUST NOT strength. Alongside that ban, implementations are advised (SHOULD) to watch for sensitive content, control who can access logs, validate every data field, and apply rate limits to messages. These prohibitions and recommendations form the security requirements of the Logging feature, which protocol version `2026-07-28` marks as deprecated.